Reaching Foundry with the work account signed in to Office takes two grants: the Cognitive Services User role on the resource for members, and `user_impersonation`, an Azure Cognitive Services delegated permission, for the Entra app. An ID-token gateway calls for a different set, namely `openid`, `profile`, `email`, and `User.Read` from Microsoft Graph, all delegated. The app's permissions need admin consent in either case, which is the third and last step of Microsoft sign-in setup for Claude for Microsoft 365.